A team that wants to see vertical demos of commerce agents on Claude, or to request a working session, goes to claude.com/solutions/commerce. For the engineering details, there is a deep-dive at claude.com/blog/the-anatomy-of-effective-commerce-agents. To get the code itself, the team forks github.com/anthropics/commerce-agents, the repository that holds Anthropic's commerce agents blueprint with its reference shopping and merchant agents.